A toolpath can pass Fusion's validity flag and still cut the wrong region, so each one is checked by geometry before its time counts. Its points are read and tested against where the operation is meant to cut, with three things logged per operation: the points read, the points inside the intended region, and the pass or fail result. Failed operations get no time. Earlier, generation is followed by polling `isGenerating` / `hasToolpath`, and old toolpaths are cleared before a regeneration. The Claude for Manufacturing quote-build skill builds this into its CAM path because `isToolpathValid` alone is not enough.